**Q: A request landed in our intake channel that belongs to the payments engineers. Can Claude Tag move it over without the requester explaining everything again?**

Use the `!fork` command from inside the request's Slack thread, and name the owning team's channel:

```text
@Claude !fork #payments-eng take this request: the reporter needs refunds on partial orders, and their screenshots and the duplicate check are in the linked thread.
```

Claude starts a new thread in that channel with the request as background, and it leaves a link in the original thread. The requester can follow the work from there without being re-asked for details.

The channel you name must be public, and both you and Claude must be in it.